**Idea-generation on crowding and hit rates**

The idea-generation skill in anthropics/financial-services advises avoiding crowded trades. To spot them, it says to check three things: ownership data, short interest and how many analysts cover the name. The skill also recommends tracking idea hit rates over time, in order to learn which screens and approaches produce the best ideas.